Turning a design into a shareable PDF is one of several PDF jobs that can be done from a Claude conversation. The others are organizing pages, editing content, redacting sensitive information, adding annotations, and reviewing a document in an interactive viewer. The Claude marketplace listing groups these under "Create, review, and refine PDFs", a key capability of the Adobe for Claude plugin.